**Can Claude Haiku 5.5 continue a paused turn on Google Cloud?**

Yes, in beta through the Messages API, whether Claude Models on Google Cloud is Google managed or Anthropic managed. The same is true on Microsoft Foundry (hosted on Anthropic) and on the Claude API. Alongside Claude Haiku 5.5, those platforms cover Claude Sonnet 5, 5.5 and 5.6, Claude Opus 4.8, 5, 5.5 and 5.6, Claude Mythos 5, 5.1 and 5.2, and Claude Fable 5, 5.1 and 5.2. The capability is called Resumable Messages, and requests enable it with the `resumption-2026-10-08` beta header.